Stop reason `refusal` on a request using `pause_after_compaction` can mean that safeguards blocked the summary. The request still pauses, and the `compaction` block is present without content. The policy category, if there is one, is in `stop_details`, named `stopDetails` in Java and PHP and `StopDetails` in C# and Go. Since no summary exists, the original messages must be kept when continuing. The option belongs to threshold compaction, the beta Claude Messages API feature (`compact_20260112` edit) that summarizes older context at a token threshold.